Watching an agent request the same website on every run, a platform developer wonders how access that proved useful becomes permanent, and how unused access goes away. The openshell-policy demo in anthropics/claude-quickstarts walks through both after its first session. A profile holds the policy files for one kind of agent, and its `policy.yaml` is the starting policy for new sessions.

`agentpolicy promote` prints the example.com grant as a diff of that `policy.yaml`, because the first session used it. The demo script applies the diff, standing in for the person who would read it. The second session then reads example.com with no proposal at all.

Finally, `agentpolicy shrink` shows which starting grants would be removed for disuse. When it has too little evidence for its window of time, it refuses, on the principle that missing evidence is not evidence of disuse.